The QuickDesign skill's reference file `first-frame-not-camera-motion.md` (anthropics/claude-plugins-community) separates two kinds of motion wording in Seedance 2.0 R2V (reference-to-video) prompts. Action lines describe what the subject does, and the file says Seedance respects them well. Camera-motion lines describe how the lens moves, and Seedance ignores or randomizes them. Subtle character motion tied to a specific beat is fine, as in "Her head turns toward the camera with a soft smile". "The camera slowly orbits around her" is pure camera direction and unreliable.